**`allowedEgressHosts` and Code's shell sandbox**

`allowedEgressHosts`, the list of reachable hosts in Claude Desktop on 3P (third-party deployments), also affects Code's sandbox. Any list other than `*` locks any shell sandbox on. Leaving the key unset does the same, unless only a local file sets up the app and `blockReadsOutsideWorkingDirectories` is off. Claude Code managed settings usually win over this when they do not set `parentSettingsBehavior: merge`.